**Q: How do I let curl reach one extra host from an OpenShell sandbox, and undo it afterwards?**

The NVIDIA OpenShell quickstart for Claude Managed Agents adds a network rule to a single sandbox, named in `$sandbox`, with `openshell policy update`:

```sh
openshell policy update "$sandbox" \
  --rule-name example \
  --binary /usr/bin/curl \
  --add-endpoint example.com:443:read-only:rest:enforce
```

The same command removes the rule by name:

```sh
openshell policy update "$sandbox" --remove-rule example
```

To give the rule to every new session, add the equivalent YAML under `network_policies` in `policy.yaml`, the quickstart's policy file. It has a `name`, a list of `endpoints` and a list of `binaries`:

```yaml
  example:
    name: example
    endpoints:
      - host: example.com
        port: 443
        protocol: rest
        enforcement: enforce
        access: read-only
    binaries:
      - path: /usr/bin/curl
```